**Package managers are allowed, yet the agent cannot fetch a page**

A developer enables `allow_package_managers` in a Claude Managed Agents cloud environment with `limited` networking and expects `web_fetch` to reach more hosts. It does not, and `allow_mcp_servers` would not help either: under the rule introduced on October 7, 2026, neither setting adds hosts for `web_fetch` or `web_search`. The host has to be listed in `allowed_hosts`. Be aware that listing it there gives the sandbox access to that host as well.